The effect waterfall opens the narrative of a report written by Anthropic's clinical-trial-forecast skill. The skill's report style guide lists its bars in this order: phase 2 delta, selection correction, haircuts, retention, true phase 3 effect, observed. It begins with the effect seen in phase 2, and the selection correction is the winner's-curse adjustment to that figure. The stages of the narrative then follow the bars of the waterfall.